**Calling Test a Telemetry Destination with curl on the Claude API**

Test a Telemetry Destination is called on `api.anthropic.com` as a POST with an empty body, signaled by `Content-Length: 0`. The API key goes in an `Authorization: Bearer` header, and `$DESTINATION_ID` holds the ID of the destination, which starts with `tdst_`.

```bash
curl https://api.anthropic.com/v1/organizations/telemetry_destinations/$DESTINATION_ID/test \
    -X POST \
    -H 'Content-Length: 0' \
    -H 'anthropic-version: 2026-10-21' \
    -H "Authorization: Bearer $ANTHROPIC_API_KEY"
```

The call sends one test span to the destination and reports its answer.